**Decision guide: `azure` or `oauth_exchange` for your model gateway**

When a self-hosted Claude Managed Agents server sends model calls through a gateway that you run, `inference.credentials.supplier` controls how the server gets the credential it presents. Two token-based suppliers are easy to confuse. These questions separate them.

*Does the gateway validate Microsoft Entra ID tokens against its own app registration?* The `azure` supplier is built for that case:

```yaml
inference:
  credentials:
    supplier: azure
    azure: { scope: "api://11111111-2222-3333-4444-555555555555/.default" }
```

Build `scope` from the registration's application ID URI or application ID plus `/.default`. It must be the gateway's own registration. If you named some other resource, the gateway's operator would receive a token that lets them act as the server on that resource.

*Must the gateway know which person is calling?* Then `azure` is the wrong choice. Its token names the server's Azure identity and carries no person, so choose `oauth_exchange`. Under that supplier the server asks an HTTP callback that you build for an assertion (a signed statement, typically a JWT), then swaps the assertion at your OAuth token endpoint for the access token that goes to the gateway.

The callback can tell callers apart because each request includes `principal`, the session's creator. A single sign-on caller appears with their `issuer_url` as `issuer` and their subject as `subject`. The server API key appears as `{"issuer": "cma", "subject": "server"}`.

*With `oauth_exchange`, whom does the token name?* The callback's `200` reply, such as `{ "assertion": "<signed JWT>", "reuse": "session" }`, sets the sharing rule. For a token tied to one user, keep the default `session`, which only the requesting session can use. Return `deployment`, which sessions share, solely for an organization-level token with no person in it.

Whoever settles on `azure` should run a turn through the gateway under the identity the servers will use before depending on it.